Before enabling adaptive thinking for a Claude model, Python code can confirm support in three steps: retrieve the model from the Claude Models API, make sure its feature data is present, and read the flag. The middle step matters, since the Anthropic Python SDK may return `None` for `capabilities`. The `:=` operator handles the test and the assignment together, and the flag itself sits at `thinking.types.adaptive.supported`.

```python
def has_adaptive_thinking(model_id):
    m = client.models.retrieve(model_id)
    if caps := m.capabilities:
        return caps.thinking.types.adaptive.supported
    return False
```